Monday's dependency update breaks a recipe site's cooking assistant. The TypeScript service, which resends a long ingredient-substitution guide with every question, ran fine last week and now throws this on each call to Claude:

```text
TypeError: Cannot read properties of undefined (reading 'messages')
```

The failing line is the one that uses prompt caching, the Claude API feature that reuses a repeated prompt prefix to cut cost and latency. In the Anthropic TypeScript SDK, this error typically appears after an SDK upgrade or when code follows an outdated example. Prompt caching is available on `client.messages`, with no beta prefix. The old line reads:

```typescript
client.beta.promptCaching.messages.create(/* ... */);
```

It should become:

```typescript
client.messages.create(/* ... */);
```

The request itself opts in to caching with `cache_control`, placed either at the top level or on individual content blocks.